The Light connector gives Claude access to people and approval information in Light, a finance platform for company spend, bills, cards and accounting. Its Claude marketplace listing says that a connected user can ask Claude to find team members and see pending approvals. The tool list on that page includes `get_user_details` and `approve_task`.